A team lead tries to set up a workspace with the short code "web2" and the color "green" and wonders whether either would be accepted. Under the Canopy build plan, in Anthropic's archived `riv2025-long-horizon-coding-agent-demo` repository, neither would. `CreateProjectSchema`, the Zod schema for new projects in this JIRA-like app, requires a `name` of 1 to 100 characters and a `key` of 2 to 10 uppercase letters. The optional `color` must be a six-digit hex code.

```typescript
name: z.string().min(1).max(100),
key: z.string().min(2).max(10).regex(/^[A-Z]+$/, 'Must be uppercase letters'),
color: z.string().regex(/^#[0-9A-Fa-f]{6}$/).optional(),
```

"web2" has lowercase letters and a digit, so it fails the `key` pattern, and "green" is not a hex code. The full `ProjectSchema` adds a UUID `id`, `issueCounter` (default 0), `isArchived` (default false) and `settings` (default `{}`), along with timestamps.